**Removing several Claude conversations in one action**

Say five old chats need to be cleared from the Claude app. Opening and deleting them individually works, but they can also go together. The user brings up Recents by hovering at the left side of the window and picking "View all", then hovers over each of the five and ticks its selection box. Once all five are checked, the button that deletes them as a group is "Delete Selected".